Someone with a Windows PC who wants an AI agent to convert STEP, IGES, STL, OBJ, FBX, glTF, 3MF or other 3D and computer-aided design (CAD) files can find a plugin for that job in the Claude marketplace. The listing says the conversion runs locally, on the person's own files. That plugin is called 3D CAD Converter, and it lets the agent operate the 3D CAD Converter program on the PC.